**For customer attribution on Microsoft Foundry, what exactly gets linked to what? I keep mixing up the pieces.**

There are two sides. One is a Claude API organization, where you create the user profiles (each registers an end customer and has a `uprof_` ID), since Microsoft Foundry has no `/v1/user_profiles` endpoints of its own. The other is the organization that holds your Foundry resource. You link that second organization to the Claude API organization, and you do so before sending a profile ID on any Foundry request.

Check one condition before you begin: attribution on Foundry works only for deployments hosted on Anthropic. Once the link is in place, send the customer's ID on every request for that customer, because requests without a profile aren't attributed to anyone.